instagram-feed-approval-handoff is a skill in the Claude marketplace plugin Instagram Posts Skills - Automations.app. According to its listing on claude.com, it validates the posting package for an Instagram static image or carousel. The validation includes the exact assets, captions, rights, accessibility, claim substantiation, account/format assumptions and human approval.